Tomás, a junior engineer at a ticketing startup, has been asked to design a booking feature. The `/architecture` skill in Anthropic's Engineering plugin gives him a format for recording the decision. What he lacks is a method for collecting what the feature must do, working out how it holds up as traffic grows, and weighing one approach against another.

For that depth, `/architecture` sends readers elsewhere. It points to a separate skill, `system-design`, for detailed frameworks on three subjects: requirements gathering, scalability analysis and trade-off evaluation. Those are the three gaps Tomás has. He can turn to `system-design` for the frameworks and use `/architecture` to create an Architecture Decision Record (ADR) or to evaluate the design he arrives at.